A freelance grant writer drafts every proposal in Microsoft Word and keeps a browser tab open beside it, copying paragraphs out to a chat window and pasting the answers back. She pays for a Claude Pro plan and wonders whether there is a way to get help without leaving the document.

Claude for Word fits this need. It is an add-in, a small extension that runs inside Microsoft Word, and it brings Claude into the document workflow itself. It is generally available to Pro, Max, Team, and Enterprise plans, so her Pro plan qualifies. She installs it from the "Claude for Microsoft 365" listing on Microsoft AppSource, opens Word, activates the add-in, and signs in with her Claude account. From then on she can ask about the proposal and edit passages where she writes them.